Once the Claude Messages API has halted on a summary, a Python program still has no answer from Claude Opus 5.6 and must ask again. The halt comes from an initial beta request sent with `betas=["compact-2026-01-12"]` and `context_management={"edits": [{"type": "compact_20260112", "pause_after_compaction": True}]}`. The follow-up stores the paused response and repeats `client.beta.messages.create` with the plain edit:

```python
messages.append({"role": "assistant", "content": response.content})
response = client.beta.messages.create(
    betas=["compact-2026-01-12"],
    model="claude-opus-5-6",
    max_tokens=16000,
    messages=messages,
    context_management={"edits": [{"type": "compact_20260112"}]},
)
```

Two cautions apply. A `compaction` block whose content is `None` carries no summary, so the original messages must be retained. Detecting the pause only through the `compaction` stop reason misses refusals.